**Scenario: modes, prompts, and memory checks in a Claude Desktop task**

An analyst works in a third-party (3P) deployment of Claude Desktop that allows Auto mode, one of the permission modes that govern when Claude asks for approval. After the update to v20.12914.0 (2026-12-31), she noticed three differences and asked her administrator about them.

First, the row under the message box where she used to pick a task's permission mode was gone. The picker had moved to the + menu, under Permission mode, in organizations that allowed Auto or Skip all approvals. She saw no icon beside + because the icon showed any mode but Auto. In the same menu she found files and ready-made prompts from the organization's connectors, which appeared in chats and tasks on the user's computer for connectors that offer them.

Second, one connector tool prompted her on each call although the task was in Auto mode. That tool was set to "Always ask", an option that the release added for the tools of an organization's connectors where Auto mode is available. Claude asked before every use of such a tool, including in Auto mode.

Third, something she expected in memory wasn't there. The administrator named two possible reasons from this release. An automatic safety check now covered what Claude saves to memory in the Claude tab, and what failed it wasn't saved. Their deployment also had `skillScanningEnabled` set to `true`, so a memory that couldn't be checked wasn't saved either. Each save was checked up to twice, which used tokens of one of the organization's most capable models.